Instant Website by WeInc, a plugin in the Claude marketplace, needs a WeInc account. A user without one can create it free at the point when Claude asks them to sign in. Making a site costs nothing, and neither does putting it live on its weinc.app address. Using one's own domain is part of a paid WeInc plan.